To decide whether a catering deposit may be paid, a corporate events tool scans the text its chat-reading tool returns and marks the deposit approved whenever it sees the word "approved". Anyone who can post in that chat can unlock the payment.

The app uses async tools on the Claude Messages API, where the approval request gets a `tool_result` with `status: "running"` and Claude carries on until a later result arrives. In this setup the application should refuse a risky call until its own records show that the approval or check passed. Where those records come from matters: they must be filled by the approver or the checking system itself, not from anything Claude sends and not from text that a tool passes on.

The fix is to let only the budget owner's own action write the approval record, and to have the payment function read that record alone.